`scope_id`, set to a session ID on a Files API list request, is the first step in retrieving deliverables from Claude Managed Agents (beta). The agent writes its output files to `/mnt/session/outputs/` inside the sandbox. Listing with `scope_id` returns those files, and each one is then downloaded by its ID. The filter has a requirement: the list request must carry the `managed-agents-2026-04-01` beta header.